On a server tool result block in the Claude API, `tool_use_id` repeats the `id` of the `server_tool_use` block that it answers, and that match is how the two pair up. Position is no guide. In a turn that mixes server tools (run by the API) with client tools (run by you), the call appears only in the first response, the result appears only in a later one, and the call is not repeated there.